**Q: I maintain a skill in Anthropic's small-business plugin. A connector call failed on its parameters, then worked on retry with different ones. Where do I record that?**

Add a row to `shared/connector-call-shapes.md` instead of putting the note in one skill. That file gives the reason itself: when a call fails on shape and succeeds on retry, a row in the shared table means every skill that touches the connector gets the fix at once. The table is kept to call shape, meaning the parameters a call requires. Behaviour traps belong in the connector's own trap file, such as `quickbooks-report-traps.md` or `gmail-inbox-traps.md`.